**An older build server refuses to run the runner with Anthropic-served git**

Olu repurposed an aging build server to host a Claude Code self-hosted runner (public beta, Team and Enterprise plans). After he asked it to let Anthropic handle git, the runner wouldn't start.

The Anthropic git proxy, enabled by `--use-anthropic-git-proxy`, has three requirements:

- **Claude Code v2.1.267 or later.**
- **`--capacity 1`**, the default, meaning one session at a time per runner process. Parallelism comes from running more replicas.
- **Git 2.32 or later**, because older git ignores the per-session git configuration that the runner sets up for the proxy.

The runner refuses to start when the capacity or git requirement is unmet, so Olu checks those two first. He upgrades git if needed and runs the runner as a dedicated user or in a container, since the flag replaces that user's global git config.